A developer running a recipe assistant on Claude has one rule that cannot slip: every measurement must be metric. He mentioned it once, midway through several pages of setup text about cuisines and formatting, and worries that it will be overlooked.

For a constraint that Claude absolutely must follow, state it early in the system prompt, the standing instructions given to the model, and restate it near the end of the context. The reason is that large language models weight the beginning and end of a long context more heavily than the middle, so a rule mentioned once in the center sits in the weakest spot. His revised arrangement looks like this:

```text
System prompt, opening line:
Give all measurements in metric units.

[cuisine notes, formatting guidance, recipe material]

Near the end of the context:
All measurements must be in metric units.
```